**Who actually has to re-examine their tool loop for Claude Opus 5.6? Everyone with tools?**

This particular step is narrower than that. It targets Messages API integrations that use both kinds of tools, server tools and client tools. If yours does, check your tool loop when you migrate to Claude Opus 5.6. The condition depends on your tool mix and not on your current model, so it holds equally for Claude Opus 5.5, any earlier Opus model back to Claude Opus 4.1, and Claude Sonnet 5, Sonnet 5.5 or Sonnet 5.6. An integration with only one kind of tool doesn't meet the condition, though other tool-related migration steps can still apply to it.